Every Monday, someone at a craft brewery's distribution arm compares a text file of approved supplier sites with what Claude is really permitted to reach. Their developer wants a job that reconciles the two. The Claude Tag API (beta, Claude Enterprise organizations only) exposes these rules as domain entries inside a Bundle, under this base URL:

```
https://api.anthropic.com/v1/organizations/claude_tag/bundles/{bundle_id}
```

The job begins with `GET /domains`, which returns the Bundle's entries as a paginated list, so it has to handle more than one page. A supplier that is missing gets `POST /domains`, which adds an entry and returns it. An entry that has drifted gets `POST /domains/{domain_id}`: updates use `POST` too, and the response is the updated entry. To inspect a single entry, the job calls `GET /domains/{domain_id}`. Requests need an Enterprise Admin API key and the Claude Tag API headers.